The sandbox runtime (`@anthropic-ai/sandbox-runtime`, a beta research preview for isolating the whole Claude Code process) blocks the highest-risk writes with no configuration from you. `denyWrite` takes precedence over `allowWrite`. At the project root, it denies writes to `.git/hooks`, `.mcp.json`, `.claude/commands`, `.claude/agents`, and shell startup files. Writes to `.git/config` are denied as well, unless you set `filesystem.allowGitConfig: true`.